**The Claude Opus 5.6 tokenizer**

The tokenizer behind Claude Opus 5.6 can turn the same text into up to about 35 percent more tokens than Claude Opus 4.6, 4.5 or 4.1 did. When migrating from one of those models, add headroom in three places: `max_tokens` (`maxTokens` in Java and PHP, `MaxTokens` in C# and Go), compaction triggers, and cost estimates. Any estimates your client computes itself should be checked against token counting.